Step 4 of the `inspection-to-capa` skill, part of the Claude for Manufacturing plugin, tells Claude to read prior tickets, inspection data and production history together, aligned onto one zone-aware timeline. The clocks of those sources are to be verified first, before any correlation. Where alignment cannot be verified, the instruction is to refuse to correlate and to state which conclusions survive anyway.